**Q: I'm planning a custom subagent for every job I can think of in our repo. More specialists should mean Claude Code always has the perfect one to pick, yes?**

It tends to work the other way. Anthropic's April 7, 2026 Claude Code subagents guide grants that defining a custom subagent for everything is tempting, but warns that flooding Claude with options makes automatic delegation less reliable. Custom subagents are reusable specialists, such as a security reviewer or a test writer, that Claude Code delegates to when a task matches their description. According to the guide, most teams settle on a handful of well-scoped agents rather than a sprawling roster. It lists "too many specialist agents" among the situations where subagents should not be used.